**Q: Where exactly does `disable_parallel_tool_use` go? On each tool definition? At the top of the request?**

Neither. In the Claude API it is a boolean inside the `tool_choice` object, next to `type`:

```json
{"type": "auto", "disable_parallel_tool_use": true}
```

Set to `true`, it limits Claude to at most one tool call per response. Leave it out and Claude may request several tool calls in a single response, so your loop needs to handle more than one. Any `tool_choice` value can carry the flag, provided the model accepts that value: Claude Opus 5.6 and Claude Sonnet 5.6, for instance, return a 400 for types `any` and `tool`. Paired with `auto` as above, the flag is a ceiling, and Claude can still answer without calling a tool.